**Q: My Next.js app with the Zoom Video SDK UI Toolkit lives under a subpath, and my token endpoint is sending back HTML where I expect JSON. Where do I look?**

Check the basePath in your fetch URL. That is the advice the Zoom plugin's `ui-toolkit/web` skill (anthropics/knowledge-work-plugins) gives when an API returns HTML instead of JSON. For a subpath deployment, the skill sets both `basePath` and `assetPrefix` to that path in `next.config.ts`:

```typescript
// next.config.ts
const nextConfig = {
  basePath: "/your-app-path",
  assetPrefix: "/your-app-path",
};
```

API routes are then fetched with the full path, subpath included:

```typescript
fetch('/your-app-path/api/token', { ... })
```

Replace `/your-app-path` with your own subpath in all three places, and confirm that the fetch call includes it.